**`permission_error` on one resource, while my other Claude API calls work. What controls this?**

A 403 `permission_error` tells you that the API key you sent lacks permission to use the specified resource. Open the Claude Console (https://platform.claude.com) and review two things: your organization's access and the workspace settings.

If the failure came from Claude Code or the Claude Agent SDK, consider one more cause. Continuing a conversation that belongs to another organization can produce a 403 in those two tools, so check whether the conversation you picked up came from a different organization.

Claude Models on Google Cloud (Anthropic managed) has its own checks for a 403: whether `claude.googleapis.com` is enabled, the caller's IAM role, and the request's path.